**Q: Writing shell completions for `ant`. Exact list of `--format` values, please, plus any traps.**

The Claude API's `ant` CLI accepts seven: `auto`, `json`, `jsonl`, `yaml`, `pretty`, `raw` and `explore`.

The trap is `pretty`. The name suggests pretty-printed JSON, but it draws a box around the response for a person to read, and what it prints isn't JSON. Don't feed it to a parser. Indented JSON comes from `json` or `auto`:

```bash
ant models retrieve --model-id claude-opus-5-6 --format json
```

For your completion descriptions: `jsonl` writes each list item as one line of JSON, `yaml` writes YAML, `raw` prints the response body's raw JSON bytes without auto-paginating, and `explore` opens the interactive explorer, a terminal view for browsing large responses.